Fenwick, operations lead at a publishing house, wrote a program that prints three lines: the budget used, a Markdown link to the spending dashboard, and a long explanation. Above the message box, editors see only the first of them.

The status line in Claude Desktop on third-party (3P), turned on with `sessionStatusLine` in version 4.4212.0 or later, shows the first non-empty line of the program's standard output, read as UTF-8, up to 200 characters. Markup and links show as plain text, so moving the Markdown link into the first line would display its brackets and address as typed. A line wider than the message box ends in "…" and shows in full on hover. Fenwick cuts the output to one short line with the budget figure at the start.